The `tunnel.connectTokenSecret` value in a Helm install's `values.yaml` drives the swap of a leaked connect token on a Claude Enterprise MCP tunnel, when you store the token yourself. The order is:

1. Record the name that the value holds now.
2. Create a new Kubernetes Secret with the new connect token.
3. Set `tunnel.connectTokenSecret` to the new Secret's name.
4. Apply the change.

The old Secret holds the leaked token. Never set its name again, and never roll back to a revision that names it.